**Q: I'm new to testing AI agents and just got handed our retail assistant. What categories of test cases am I supposed to cover?**

Anthropic's "A guide to the anatomy of effective commerce agents" (September 2, 2026) lists five types of eval cases:

1. **Core requests**, which make up the bulk of traffic.
2. **Context-dependent requests**, such as references to what is on screen, carried-over constraints, and memory.
3. **Safety and brand cases**, where a failure costs money or trust.
4. **Interface evaluations**, which check things such as whether the right component is rendered.
5. **Requests that belong to multiple capabilities at once**, such as a question about pricing and inventory together.

The guide also advises pairing each positive case with a negative counterpart.